**Three status codes, one fix, when listing Safety Cases**

Whether the status is 404, 403, or 401, a developer whose request to list Safety Cases fails has the same job to do. The Safety Cases API treats all three as a reason to verify how access was configured. Go through the access setup known as "Get access" and confirm that your configuration matches each step, leaving none out.